`approve` and `deny` are the two Python SDK methods that resolve a Claude Enterprise spend limit increase request. Both take the request ID, such as `slir_01AbCdEfGhIjKlMnOpQrSt`. Only `approve` also takes the new cap, supplied as an `amount` string in minor units like `"75000"`. Add `suppress_notification=True` when the organization's own system notifies the requester. Either call needs the `write:spend_limits` scope.

```python
import anthropic

client = anthropic.Anthropic()

increase_request = client.beta.organization.spend_limits.increase_requests.approve(
    "slir_01AbCdEfGhIjKlMnOpQrSt", amount="75000", suppress_notification=True
)

print(f"id: {increase_request.id}")
print(f"status: {increase_request.status}")
```